Which settings apply to each attempt when another model takes over a refused request on the server side? Claude Platform defines how those settings resolve, attempt by attempt, and also how this kind of fallback works with other features. The feature is server-side fallback, and a developer configures it in a Claude API request through a field named `fallbacks`, which has documented rules of its own.